**Saved the change, but nothing looks different**

Amara, a help desk technician at a university press, grants a connector to the design team's role and asks a designer to try it while they're on a call. The connector doesn't appear. She is about to delete the role and rebuild it.

Rebuilding is premature. In Claude Enterprise, changes to custom roles, including connector permission changes, may take up to 15 minutes to take effect, and members may need to refresh their browser to see updated access. Amara should wait out that window, ask the designer to refresh, and test again. To see what the designer's roles grant, she can open the "⋮" menu on the designer's row in Organization settings > Members and select "View effective role," which lists the member's capabilities, admin permissions and connectors with the role that grants each.